A platform engineer at a consultancy supports three client projects: one calls Anthropic directly, one goes through AWS, and one goes through Google Cloud. He has started three separate header tables in his HTTP wrapper, assuming that each route needs different version strings.

For the Create Environment endpoint (`POST /v1/environments`), one pair of version headers covers all three. The endpoint is in beta, and Anthropic's example requests for the Claude API, for Claude Platform on AWS and for Google Cloud (Anthropic managed) all send the same values:

```bash
-H 'anthropic-version: 2026-10-21' \
-H 'anthropic-beta: managed-agents-2026-04-01' \
```

The `anthropic-beta` header specifies the beta version or versions a request wants to use, here `managed-agents-2026-04-01`. He moves both lines into a shared constant and keeps per-platform code only for what differs between the routes: the URL, the authentication method and the way the workspace is identified.